**Does raising someone's spend cap in Claude Enterprise also unlock extra permissions for incident work? I assumed the two came together.**

They are two separate changes. The Spend Limits API adjusts a member's cap, while broader access comes from group membership. Set up an incident-responders group ahead of time and give it a custom role that grants the access responders need. When an incident opens and a responder needs that access, add them to the group.

Membership should last only as long as the incident. Once your incident management system marks it closed, take the member out with `DELETE /v1/organizations/rbac_groups/{rbac_group_id}/members/{user_id}`, in the same rollback that reverts the cap. Responders who need only more budget can skip the group step.